The `generate-changelog` command in the anthropics/claude-agent-sdk-python repository instructs Claude to follow the existing format of CHANGELOG.md when it writes the entry for a new version. It lists sections like these:

- Breaking Changes (if any)
- New Features
- Bug Fixes
- Documentation
- Internal/Other changes

Not every section has to appear. Claude is told to include only those that are relevant based on the actual changes, and to write clear, user-focused descriptions.